A neuroscientist trains a single-cell model on her workstation's modest graphics card, and the run dies partway with a message that the card has no room left.

For this CUDA out-of-memory error, the scvi-tools troubleshooting guide in Anthropic's bio-research plugin says the model or batch does not fit in GPU memory, and it gives five fixes to try in order: a smaller batch (the default is 128), a smaller model, fewer genes, clearing the GPU cache between models, and finally the CPU if the GPU is too small.

```python
model.train(batch_size=64)                                  # 1
model = scvi.model.SCVI(adata, n_latent=10, n_layers=1)     # 2
sc.pp.highly_variable_genes(adata, n_top_genes=1500)        # 3
adata = adata[:, adata.var['highly_variable']].copy()
import torch
torch.cuda.empty_cache()                                    # 4
model.train(accelerator="cpu")                              # 5
```

She starts with the batch size and moves down the list only if the error persists.